`renew_before`, at `inference.credentials.renew_before`, does two jobs on a self-hosted Claude Managed Agents server whose model gateway credential supplier is `oauth_exchange`. It is a renewal margin: this long before a cached token expires, the server stops using it and fetches another for the next model call. It is also a minimum: a token valid for less than this value is refused. The default is `90s`, and the value you choose has to stay below your tokens' lifetime.